**So Claude was happily running my tests, and then Claude Code started refusing commands with `Sandbox is required`. What happened, and how do I get going again?**

Bash sandboxing, the feature that runs Claude's shell commands in a sandbox, failed in a session that requires it. A session with the `sandbox.failIfUnavailable` setting on is one example. The cause appears in the error message itself. Look for one of these two phrases and read what comes after it:

* `but failed to initialize:`
* `stopped being available in this session:`

The text following the phrase is the reason to fix. Once you've dealt with it, restart Claude Code. On Linux and WSL2, install the `bubblewrap` and `socat` packages before trying other fixes.